**I only care about web search limits for a workspace. Any way to filter, or do I have to sift the whole response?**

Filter on the server with `group_type`, an optional query parameter of the Claude API's List Workspace Rate Limits endpoint. It accepts six values: `"batch"`, `"files"`, `"model_group"`, `"skills"`, `"token_count"` and `"web_search"`. For your case:

```bash
curl "https://api.anthropic.com/v1/organizations/workspaces/$WORKSPACE_ID/rate_limits?group_type=web_search" \
    -H 'anthropic-version: 2026-10-21' \
    -H "Authorization: Bearer $ANTHROPIC_API_KEY"
```

Keep in mind that the endpoint lists only groups with a workspace-level override by default. If the workspace has no override for web search, set `include_inherited=true` as well so that limits inherited from the organization are listed.